**We've only ever matched on claims in our Claude API federation rules. What else can show up in the `match` part of a rule?**

The `match` object returned by Create Federation Rule (`POST /v1/organizations/federation_rules`) can hold four fields: `audience`, `claims` (a map of claim names to string values), `condition` and `subject_prefix`. It describes what a verified JWT must satisfy, and all populated matcher fields must pass. The response shape, with placeholder values, is:

```json
"match": {
  "audience": "audience",
  "claims": { "foo": "string" },
  "condition": "condition",
  "subject_prefix": "subject_prefix"
}
```

When creating a rule, you need at least one of `subject_prefix` (not a wildcard-only value like `*`), `claims` or `condition`. Setting `audience` alone is not sufficient, and neither is an `iss` claim equal to the issuer's own `issuer_url`.